A contracts manager at an engineering firm knows a subcontractor missed its delivery and has the agreement and emails to show it. He has not yet found the exact statute to cite and worries that this will stall preparation.

It need not. The demand-intake skill in the litigation-legal plugin of Anthropic's claude-for-legal repository asks what happened and when, because dates matter for statutes of limitations and notice periods. It asks what evidence exists, such as contracts, emails, records and witnesses, and invites him to share it: "If you can share the underlying contract, correspondence, or evidence, the draft will be materially sharper. Paths work."

For legal basis it asks for specific contract provisions, governing law, and statutes or rules relied on. Placeholders are acceptable for those statutes or rules, because the draft will flag `[CITE:___]` anyway.